**Domain capture and additional allowed email domains**

Domain capture determines whether Owners of a Claude Team or Enterprise organization can add allowed email domains themselves. An organization starts with one allowed domain for its members, the one used to create it. Once the account exists, Owners can add more domains through "Add or edit domains," an option that applies to organizations not using domain capture.